**Questions and Answers: What the Bonsai Plugin Lets Claude Do**

*Bonsai is a client-management and business tool for freelancers and consultants that connects to Claude as a plugin.*

**Can Claude write a contract with it?**
Yes. Claude drafts contracts, proposals and quotes from the user's templates, with pricing and taxes included. A sample request is "Draft a web design proposal for Acme."

**Who sends the finished document?**
The user does, reviewing the draft and then sending it from Bonsai.

**How are hours recorded?**
The time tracking feature logs hours to a project or to a task, for instance through "Log 2 hours on the Acme project." It also shows what remains unbilled. Bonsai's claim is that every billable hour is recorded, "so none go unpaid."

**Which listed tools create records?**
Thirteen do. For people and sales there are `create_company`, `create_contact` and `create_deal`. For written material there are `create_doc`, `create_comment`, `create_note` and `create_note_link`. Delivery is covered by `create_project`, `create_project_budget`, `create_task` and `create_time_entry`, and billing by `create_invoice` and `create_invoice_item`.

**Which listed tools delete records?**
Six carry the `destroy_` prefix: `destroy_task`, `destroy_project_budget`, `destroy_note`, `destroy_note_link`, `destroy_invoice` and `destroy_invoice_item`.

**Which listed tools read records?**
Five are shown: `get_task`, `get_note`, `get_doc`, `get_company` and `list_board_groups`.